Between 5 minutes and 1 hour is a common span for an asynchronous Claude batch request to finish. Compare that with the two lifetimes a cached prompt prefix can have, 5 minutes by default or 1 hour as the extended option, and the longer one matches the span more closely. Hence a developer sending shared-prefix work through the Message Batches API typically gets better results by writing the prefix to the 1-hour prompt cache than by relying on the shorter default.